# Decision guide: stated values and defaults in the Clinical Trial Forecast project.json

When Claude scopes a run of the Clinical Trial Forecast skill (anthropics/life-sciences), the `forecast_scope.md` prompt has it write project.json from the person's request in `question.md` and the trial's registry record. Several fields depend on what the person said or left unsaid.

**Does `question.md` define success?** If so, that definition goes into `simulation.success_definition` verbatim. If not, the value is "the trial meets its primary endpoint(s) per the pre-specified analysis".

**Did the person state a decision?** A stated decision fills `report.decision`. Without one, Claude writes what an investor or sponsor would decide on the forecast.

**Does the request name readers?** A named audience goes in `report.audience`. Otherwise it reads "drug-development decision makers and clinical-development specialists".

**Did the person ask to keep the drug confidential?** Only then is `asset.public` false. A drug named in a public registry record, the usual case, gets true.

**Is there a sponsor code?** The `asset.code` field holds it, or `""`. The drug's `name`, `developer`, `modality` and `stage` sit beside it.

**What goes in the endpoint's timepoint?** Within `indication.key_endpoint`, the field `typical_timepoint_weeks` is a number or null.

**Would the model use a candidate report section?** If it would not, the section is left out. The report has 4-7 analytical sections, each one a question that the model's parameters rest on.

Other fields are filled in every run. `simulation.target_description` gives the design, arms, N, primary endpoint and timepoint from the record, and `simulation.considerations` lists 3-8 things the parameter sheet must weigh, such as a co-primary endpoint. The `report` field also carries `goal`, `scope_note` and `flip_criteria`, the evidence that would change the forecast materially.